The Enterprise Admin Console replaces the exported configuration file when an organization that uses it connects Claude Desktop on 3P to Claude Models on Google Cloud (Anthropic managed). On claude.ai, switch to the deployment's organization and open **Organization settings > Desktop 3P > Connection**. Select that service as **Inference provider**, fill in **Google Cloud project ID** and **Claude workspace ID**, and set **Credential kind** with its fields. Add a full model ID unless you use a helper script, click **Save changes**, and onboard users. Check beforehand whether the console manages Claude Code outside Claude Desktop or Claude for Microsoft 365, since neither works through this connection.